**New Claude Enterprise admin here. What should I open for my routine check on usage and cost?**

Open the analytics dashboard. It covers adoption and spend trends in Claude Enterprise: how spend breaks down by model, who the top consumers are, and where usage is climbing. That makes it the right surface for your regular spend review. Two other surfaces fit different jobs. Analytics chat handles a one-off question asked in plain language, and the Analytics API pulls usage and cost data programmatically into your own finance tooling for reconciliation and chargeback. For the recurring look at trends, stick with the dashboard.